# Choosing a solution from the Claude Code Action guide

The file `docs/solutions.md` in the GitHub repository anthropics/claude-code-action is titled "Solutions & Use Cases". It offers ready-to-use setups for common automation tasks with Claude Code Action, the action that brings Claude Code to GitHub pull requests (PRs) and issues. Every solution is presented with working examples, its configuration details and its expected outcomes. The questions below lead to the eight scenarios it covers.

**Should every PR be reviewed?** Use automatic PR code review, which is intended for each pull request opened or updated in the repository. Check where the PRs come from first, because the action skips pull requests from forks unless `allow_fork_prs` is `true`.

**Do you want visible progress during that review?** Add `track_progress: true` to `anthropics/claude-code-action@v1` for tracking comments like those in v0.x.

**Do only certain files matter?** Choose the solution for reviewing only specific file paths, which adds a `paths:` filter under the `pull_request` trigger.

**Does the review depend on the author or on set criteria?** Three further review solutions are available: reviewing PRs from external contributors, a custom PR review checklist, and security-focused PR reviews.

**Is the task something other than a PR review?** The guide also has solutions for scheduled repository maintenance, for issue auto-triage and labeling, and for documentation sync on API changes.